Before a journal club, a medical student named Farah picks one DNA variant and wants three angles on it: what population genetics resources say, whether it matters in tumors, and whether it sits where a regulatory protein binds.

Claude Science has a plugin for each angle, all within the **Claude Science: Life sciences** set.

The Human genetics plugin covers BioBank Japan, ClinGen, FinnGen, gnomAD, and GWAS Catalog. The Cancer genomics plugin covers cBioPortal, CIViC, ClinicalTrials.gov, and PubMed. The Gene regulation plugin covers JASPAR, Rfam, UCSC Genome Browser, and UniBind.

Farah's first question points to Human genetics, where gnomAD and FinnGen are. Her tumor question points to Cancer genomics, which also reaches trials and papers through ClinicalTrials.gov and PubMed. The binding question goes to Gene regulation, with JASPAR and UniBind.